The build machines at a game studio can't be reached directly; everyone first hops through one gateway server. A tools programmer wants a Claude Desktop remote session on a build machine and wonders how to make the hop happen.

A gateway like that is a bastion, and Claude Desktop handles it through the host's entry in `~/.ssh/config`. The programmer configures either a `ProxyJump` or a `ProxyCommand` there. The choice depends on which SSH client makes the connection. `ProxyJump` works only with the device's OpenSSH client, the default on macOS and Linux. If Claude Desktop uses its built-in SSH client, for example because `sshTransport` is `builtin` or the app came from the Microsoft Store without `sshTransport` set to `system-openssh`, the entry needs a `ProxyCommand`.